A content designer maintains a writing guide for her product and keeps finding that generated text drifts away from it. She wants to know whether a newer model writes more clearly and follows directions more closely. A testimonial on Anthropic's Claude Platform page, from a customer who also discusses Canva Code, singles out this quality: "The standout in Claude Fable 5.1 is the writing: more understandable, more meaningful, and it follows our writing guidance better." The speaker backed the judgment with blind tests, comparisons made without knowing which model produced which text. In those tests against Fable 5, the speaker preferred the writing and output of Fable 5.1. This is one person's stated preference, measured against that customer's own writing guidance.